Meeting Memory by Grain, a Claude marketplace plugin that works from Grain meeting recordings, has a listing that names six things a user can do with it. A user can catch up on what changed, find the source behind a claim or decision, and recover commitments. The listing also says a user can prepare for meetings, spot patterns across conversations, and draft evidence-backed briefs, updates and emails.